**Is a ±14-point margin tight enough?**

An uncertainty of about 14 points either way is what a pass/fail eval delivers when 25 held-out cases are each run twice. Anyone hill-climbing a Claude app should see that figure for their own set before settling on a split. Running 50 cases twice narrows it to around 10 points, and adding repetitions helps in the same manner as adding cases. These figures are 95% CI half-widths, estimated as `1/sqrt(n·reps)`.